A practitioner proving a claim cares most about three kinds of event: those establishing liability, causation, damages or notice; those closing gaps the defense will try to open; and those starting statute-of-limitations clocks in the plaintiff's favor. Such events receive the 🔴 tag. Events that help the claim yet remain open to impeachment are tagged 🟡, and background context is tagged ⚪. This scheme is the plaintiff (offensive) framing used by the chronology skill of the litigation-legal plugin in Anthropic's anthropics/claude-for-legal repository.